**We prototype on the Claude API but may deploy on Bedrock, Google Cloud or Microsoft Foundry. Would the bash tool drop to a preview status on any of them?**

No. The bash tool, which lets Claude request shell commands for your application to run, has stable status on each platform that supports it:

- Microsoft Foundry
- Claude Models on Google Cloud (Google managed)
- Claude Models on Google Cloud (Anthropic managed)
- Amazon Bedrock
- Amazon Bedrock (bedrock-runtime)
- Claude Platform on AWS
- Claude API

All three of your candidate clouds appear there, with both Google Cloud variants and the bedrock-runtime flavor of Amazon Bedrock included. The current tool version is `bash_20250124`.